Moving a workload from Claude Opus 4.8 to Claude Fable 5.1 can turn successful Claude API calls into 400 errors if the requests explicitly ask for no thinking. Fable 5 and Fable 5.2 behave the same way as Fable 5.1, whereas Opus 4.7 allows the setting just as Opus 4.8 does. The rejected setting is `thinking: {type: "disabled"}`, and the Fable request needs the `thinking` parameter dropped entirely.